**Two sets of Access Transparency rules: which one wins?**

*New here. We offer EFS to customers on Claude Platform on AWS, and what I've read about Access Transparency in general doesn't match the workspace rules. Also, what is it exactly?*

Access Transparency is a Compliance API record of access to your data by Anthropic personnel, limited to what Access Transparency covers. When a company offers Enterprise Frontier Safeguards (EFS) to its customers, the workspace-level rules take precedence over the general Access Transparency rules wherever the two disagree. Your platform is included: those workspace-level rules apply on Claude Platform, on Claude Platform on AWS, and on Claude Models on Google Cloud (Anthropic managed).